GDPR is summarized in the compliance-tracking skill of Anthropic's Operations plugin (GitHub repository anthropics/knowledge-work-plugins) as a framework focused on data privacy in the EU. The skill lists four key requirements for it: consent, data rights, breach notification and a DPO (data protection officer). "GDPR" is also one of the phrases meant to trigger the skill.